# Worked example: Cross App Access in Okta for a Claude Desktop connector

An organization's employees sign in to Claude Desktop through Okta, and the administrator wants a managed MCP server to connect with no click. All devices run Claude Desktop 20.10192.0 or later, and the server's **OAuth** setting is **Bring your own client**.

**Checking support.** The administrator confirms that Okta and the server's authorization server both support MCP's Enterprise-Managed Authorization, which Okta calls Cross App Access. That makes **Auto-connect with your identity provider** (`oauth.enterpriseManaged`) the matching switch. With it on, Claude Desktop requests a signed statement of the user's identity from Okta and exchanges it at the server's authorization server for an access token. A fresh statement is needed for each token.

**Step 1: the connector's service.** The administrator registers an OAuth client there and fills in the server's entry:

| Field | Value |
| - | - |
| **Client ID** | From the new registration |
| **Authorization server** | Exactly one entry |
| **Scope** | At least one scope of the service's API |
| **Tenant ID** | Empty |

An entry that misses one of these isn't loaded by Claude Desktop.

**Step 2: the app sign-in.** Users must sign in to Claude Desktop with `openid`, `profile`, `email`, and `offline_access` in `scopes`. This organization uses `inferenceIdpOidc`, so the administrator sets `bearerTokenType` to `access_token`. The gateway will then receive the user's access token in place of the ID token, so the gateway is prepared before the change. The other route is `bootstrapOidc` with its own `clientId`, different from the one in `inferenceIdpOidc`.

**Step 3: Okta.** After every device has the step 2 settings, the administrator lets the step 2 client request access to the connector's service without a client secret. In Okta, that means registering the client as an AI agent with **Client ID only**.